An accountant copies labels from her notes into a request for a TRES Finance ledger link: "Ethereum", "Spam", "crypto". She wonders whether capital letters matter.

They do. The tres-ledger-link skill, in the TRES Finance plugin for Claude Code, sets two casing rules in its validation checklist. Values of `platforms` are lowercased, so it is `ethereum`, not `ETHEREUM`. Other enum IDs, the fixed identifiers defined in the schema, match the schema: `SPAM`, not `Spam`, and `CRYPTO`, not `crypto`. The skill also forbids display names wherever the dashboard expects enum IDs.

Her three labels become:

```
?platforms=ethereum&activities=SPAM&showSpam=true&assetClasses=CRYPTO
```

The `showSpam=true` flag is there because the skill adds it whenever `activities` includes `SPAM`. The skill warns that a wrong value silently produces a broken or empty view, and it tells Claude to look up an unknown ID with the `execute` MCP tool and not to guess.